`disableSideloadFlags` set to `true` determines which plugin install folders Claude's Read, Grep, and Glob tools can read outside `allowedWorkspaceFolders` in a local Claude Desktop Code session. Two groups qualify. The first is plugins that the device's Claude Code managed settings set to `true` under `enabledPlugins`. The second is plugins that users install from marketplaces (Claude Desktop 7.37095.0 or later), excluding marketplaces in `allowedPluginMarketplaces` and marketplaces added from a local folder or file. Claude's Write and Edit tools are refused in these folders.